**`delta.stop_details.resumption.token`**

`delta.stop_details.resumption.token` is the location of the resumption token in a paused stream under Resumable Messages, a Claude API beta. The path is inside the `message_delta` event, whose `delta` also holds `stop_reason`:

```sse
event: message_delta
data: {"type": "message_delta", "delta": {"stop_reason": "max_tokens", "stop_sequence": null, "stop_details": {"type": "max_tokens", "resumption": {"type": "available", "token": "Er0BCkYIBxgC..."}}}, "usage": {"output_tokens": 32768}}
```

In this example the stream paused at `max_tokens` and the type is `available`, so the turn can be resumed. A `message_stop` event comes next.